Antonio Simmons is planning an inventory tool for several business units and wants it to read, by program, the label categories used to organize projects in claude.ai. Before he commits engineering time, he asks whether every account can use such an interface and whether it is a finished release.

The relevant piece is the Admin API for project tags in the Claude API, which contains the Get Project Tag Key endpoint, `GET /v1/organizations/apps/project_tag_keys/{project_tag_key_id}`. It is currently a beta, and it is offered to eligible Claude Enterprise organizations. An organization lacking access to project tags receives `404` from the endpoint.

His plan should therefore depend on each organization's eligibility, send the `anthropic-beta: ce-project-tags-2026-10-09` header, and use an organization-level Admin API key scoped to `read:project_tags`.